"Meeting creation with event tracking" is a four-step example in the webhooks subscriptions reference of the Zoom plugin in Anthropic's `knowledge-work-plugins` repository. It subscribes once with `updateWebhookSubscription`, a helper that sends a PATCH request to `/webhooks/options`, then creates a meeting through the REST API. It tracks the meeting when `meeting.started` arrives and processes attendance when `meeting.ended` arrives.

```javascript
// Step 1: Subscribe to meeting events (one-time setup)
await updateWebhookSubscription(token, ['meeting.started', 'meeting.ended']);

// Step 2: Create meeting via REST API
const meeting = await createMeeting(token, { topic: 'Team Standup', type: 2 });

// Step 3: When meeting.started webhook arrives, track it
// Step 4: When meeting.ended webhook arrives, process attendance
```